Collection routes for a town's waste service are text files maintained through a Java application. When streets close, Claude should open a route and amend it, and the developer prefers a typed class to hand-assembled JSON.

The Java SDK provides one for the Claude API text editor tool: the `ToolTextEditor20250728` builder in `com.anthropic.models.messages`. It is the typed counterpart of this declaration:

```json
{"type": "text_editor_20250728", "name": "str_replace_based_edit_tool"}
```

The digits in the class name match the digits in the `type`. Other statically typed SDKs follow the same naming pattern, which helps if a neighbouring team works in another language, though that team should confirm its exact class name.

No input schema is supplied, since it is built into the model. The Java code carries out `view`, `create`, `str_replace` and `insert` itself, after verifying that each untrusted `path` remains within the project root.